Last week Fatima, Owner of a tutoring company's Claude Team plan, arranged to cut two unused places at the next renewal. Then she added a place for a new tutor, and now the cut she arranged is no longer waiting to happen.

This follows from how scheduled seat changes work on Claude Team plans. Only one scheduled seat change can be pending at a time. Three things replace the pending change: submitting a new scheduled change, adding seats, or accepting a new invite. Adding the tutor's seat replaced Fatima's reduction.

To get the reduction back, she submits it again: Organization settings > Organization and access, "Manage" under Total seats, "Add or change seats," the "-" next to the seat type, "Next," the confirmation box and "Confirm & purchase." Any later seat purchase or accepted invite would replace that change as well.